Until now, an amateur astronomer's observation planner has been a Rust program with a plain `fn main()`. He wants to ask Claude what to point the telescope at, but the call has to be awaited and can fail.

The Anthropic Rust SDK quickstart supplies a skeleton for that. `#[tokio::main]` goes above an `async fn main()` that returns `anthropic::Result<()>`, so `.await` and `?` both work inside it. `Client::from_env()?` creates the client. `MessageCreateParams`, `MessageParam` and `Model` are imported from `anthropic::types::messages`, while `Client` comes from the crate root.

```rust
use anthropic::{
    Client,
    types::messages::{MessageCreateParams, MessageParam, Model},
};

#[tokio::main]
async fn main() -> anthropic::Result<()> {
    let client = Client::from_env()?;
    // build and send the request here
    Ok(())
}
```

The project needs `cargo add anthropic` and `cargo add tokio --features macros,rt-multi-thread`. The SDK reads `ANTHROPIC_API_KEY` automatically.